**Q: I applied my third-party config in Claude Desktop and now want to tweak it. My coworker clicks "Setup" somewhere, but where is that, and why might I not have it?**

Once Claude Desktop starts on a third-party inference configuration that you applied, open your account menu at the bottom of the sidebar and click **Setup**. That reopens the in-app configuration window.

The account menu leaves **Setup** out when a managed profile or a bootstrap server supplies the configuration, so a missing entry points to one of those two. The other route to the window is **Developer → Configure Third-Party Inference…**, although the **Developer** menu does not appear if the configuration sets `developerModeEnabled` to `false`.